**Q: Our privacy team spends a lot of its week on reports and copying ticket statuses between tools. Does the DataGrail plugin for Claude help with that sort of work, or is it meant for something else?**

That is the kind of work it targets. The DataGrail plugin in the Claude marketplace is described as automating privacy operations tasks, and its listing gives two examples: data subject reporting and syncing ticket status information into other project tools. The list of examples is open-ended, closing with "etc". The automation is done using agentic workflows within Claude. DataGrail's listing says that this approach transforms privacy into "a connected, high-impact operational system", which is the listing's own characterization of the result.